Admin and Owner are the organization roles named for setting up Claude Console workspaces to offer zero data retention (ZDR) on Covered Models. The person doing the setup signs in to the Console in one of those two roles. A second prerequisite concerns the platform's customers: before starting, the platform confirms which of them are eligible for ZDR. Both apply to the Legacy ZDR setup, which is open only to eligible platforms under terms agreed with Anthropic.